**A disclosure line about charges, written before launch**

Before a real customer connects their Claude organization to your app, your product should explain which usage will land on their bill. The answer has two parts: the usage happens inside your product, and the customer or the customer's own users caused it. Only Claude usage that meets both conditions is billed to them. This disclosure is one of the things to tell customers in Linked billing, the beta Claude Platform OAuth feature for billing Claude API requests to a customer.